A build engineer, Declan, adds a Kotlin chatbot to his team's pipeline using the Gradle command he types out of habit, `./gradlew jar`. He expected one self-contained file with every library inside and did not get it. An older build machine also complains about its Java version.

Both issues are known for the Kotlin tutorial client for the Model Context Protocol (MCP). The client runs from a shadow JAR, a single archive that includes all dependencies. That file is created by `./gradlew build` or `./gradlew shadowJar`, and `./gradlew jar` is the wrong task for it.

```bash
./gradlew build
# or
./gradlew shadowJar

java -jar build/libs/kotlin-mcp-client-0.1.0-all.jar path/to/server.jar
```

For the JDK version errors, Declan needs to make sure the installed JDK on that machine is version 17 or higher.